A county archivist, Dele, has a PDF of council minutes that runs to thousands of pages. His script reads the whole thing at once and his laptop runs short of memory.

The performance tips in the pdf skill reference of the research agent, part of Anthropic's claude-agent-sdk-demos repository, give three recommendations for large PDFs. The first is to use streaming approaches instead of loading the entire PDF in memory. The second is to split large files with `qpdf --split-pages`. The third is to process pages individually with pypdfium2, a Python binding for Chromium's PDF library PDFium.

For that last option, Dele can follow the page-by-page loop that the reference uses:

```python
import pypdfium2 as pdfium

pdf = pdfium.PdfDocument("document.pdf")
for i, page in enumerate(pdf):
    text = page.get_text()
```